**Q: Here's my situation: whether our product reads on a patent comes down to what one word in the claim means. Will `/ip-legal:fto-triage` tell me which meaning is right?**

It won't choose. Deciding what a claim term means is called claim construction, and the freedom-to-operate triage skill in Anthropic's claude-for-legal ip-legal plugin lists construing claims among the things it does not do. Where construction is dispositive, meaning the outcome turns on it, the skill flags the term and both plausible constructions without picking one.

For that situation, its recommended next step is a full freedom-to-operate study by registered patent counsel, with the instruction "Do not launch on this triage."